**My Twitter thread feels flat, but I can't decide how bold to go. Can Claude show me a range instead of a single rewrite?**

It can. On Claude.ai, Claude will write several distinct strategic variations of the same piece, running from consensus-building to thought-provoking. Having them together lets you test different approaches and pick the one that fits your goals.

Name the versions that you want in a follow-up prompt, for example:

```
This thread needs to be more thought-provoking. Give me three
versions: safe, debatable, and contrarian.
```

Compare the safe, debatable and contrarian drafts, then choose the one that suits the thread's purpose.